**`"strict": false` with `headersHelper`**

`"strict": false` is required by Claude Code on any `marketplace.json` plugin entry that sets `headersHelper`, the command that prints HTTP headers for the plugin's archive download (Claude Code v2.1.238 or later). In the entry, `headersHelper` sits beside `source`, not inside it.

```json
{
  "name": "my-plugin",
  "description": "Formatting commands for internal services",
  "strict": false,
  "source": {
    "source": "archive",
    "url": "https://registry.example.com/plugins/my-plugin-2.1.0.zip"
  },
  "headersHelper": "/opt/bin/mint-registry-token.sh"
}
```